**What does AppFolio actually use Claude for?**

AppFolio, a medium-sized North American software company that serves the real estate industry, uses Claude for AI-assisted responses and task automation. It accesses the models through Amazon Bedrock, and the features run across Realm-X, the generative AI solution embedded in AppFolio's platform. The people who benefit directly are AppFolio's property management customers. Anthropic's case study on the company says the setup helps those customers save time on routine communication while keeping service secure and professional for the over eight million residents they serve.